Every task that a shared agent handles is affected when someone edits the system prompt, removes a skill or rewrites a tool description. For that reason a round of such edits should be bundled into a single change, given a variant of its own and compared with the last variant that was kept. A check-in states the size of the run beforehand, and afterwards the choice is keep, fix or revert. This procedure comes from Step 5, Upkeep, in Anthropic's single-agent-loop-kit repository.